**Q: What counts as a hard stop on delivery for the initiating-coverage skill in anthropics/financial-services?**

A: The skill's quality checklist, part of the equity-research plugin in Anthropic's repository, names six conditions under "CRITICAL DO NOT DELIVER IF". Four concern the size of the DOCX initiation report, and each is marked "INCOMPLETE": fewer than 30 pages, fewer than 25 embedded charts, fewer than 12 comprehensive tables, or fewer than 10,000 words. The fifth is the absence of an XLS financial model, which is labeled "MISSING DELIVERABLE". The sixth applies when charts are text descriptions rather than actual PNG/JPG files, and it is labeled "MAJOR FAILURE". A report that meets any one of these conditions should not be delivered.